**What is Claude Fable 5? I keep seeing the name and don't know where it fits in Anthropic's lineup.**

Claude Fable 5 is a model from Anthropic with the model ID `claude-fable-5`. Anthropic calls it a Mythos-class model and says it made the model safe for general use. When it announced the model, Anthropic described Fable 5 as the most capable model it had opened to all customers. That ranking is Anthropic's own description and dates from the announcement. Fable 5 was announced together with Claude Mythos 5, which shares the same underlying model and goes to Project Glasswing participants.